A 30% gain in response speed, measured against previous solutions, is one of the outcomes reported in a claude.com customer case study about a visual workspace for collaborating with AI. The same study lists better response accuracy and context understanding, along with optimal performance from matching best-fit Claude models to different use cases. The company reporting these outcomes after integrating Claude is Cove, which ran on Claude 3.5 Sonnet and Claude 3 Haiku.